**Q: Can a Claude Code skill tell which session it's running in?**

Yes, through a string substitution, which is a placeholder in the skill that gets replaced with a real value. Claude Code 2.1.9, released January 16, 2026, added `${CLAUDE_SESSION_ID}` so that skills could access the current session ID.

Write the placeholder in the skill wherever the ID is needed, for example:

```
Write your notes to a file named notes-${CLAUDE_SESSION_ID}.md
```

The substitution puts the ID of the current session in that spot. Keep the spelling exact, including the dollar sign, the curly braces, and the capital letters. It was added in 2.1.9, so older installations lack it.